**Q: I assumed successful SSO logins in Anthropic's compliance feed would name the second factor the person used, like an authenticator app or a hardware key. Which field holds that?**

No field value names a specific factor like that. In the Compliance API, `GET /v1/compliance/activities` returns `sso_login_succeeded` activities for users who signed in with SSO, and these carry a field called `mfa_method`. It accepts only two strings: `"not_used"` and `"unspecified"`.

The field is also optional and nullable, so a given activity may have `mfa_method` set to `null` or may leave it out. Code that reads it should handle four cases: `"not_used"`, `"unspecified"`, `null`, and no field at all.